If two brand documents contradict each other, which should Claude follow? The newer one, with one exception: an older document explicitly marked as the "official" guide keeps precedence. Alongside this tie-breaker come two related instructions, namely to favor the latest version of any document and to flag in the discovery report every item more than 12 months old that falls outside the AUTHORITATIVE category of official brand documentation. These rules belong to the recency guidance in the discover-brand source ranking of the Brand Voice plugin by Tribe AI.